**`uvx` in Agent Skills**

`uvx` runs Python packages in isolated environments and ships with uv. Agent Skills use it for one-off commands, meaning commands written directly in the skill's `SKILL.md` instructions that call an existing package without a bundled script. Its caching is aggressive, which makes repeat runs near-instant. `uvx` is not part of a Python installation, so it has to be installed separately before an agent can run commands like these:

```bash
uvx ruff@0.8.0 check .
uvx black@24.10.0 .
```